**Q: Does the claude-code-security-review action just post everything Claude flags straight onto the pull request? That's how I pictured it working.**

Not quite, because a filtering step sits before the comments. The README of this GitHub Action describes five steps:

1. **PR analysis**: when a pull request is opened, Claude (Opus 5.6 by default) analyzes the diff to understand what changed.
2. **Contextual review**: it examines the changes in context, considering their purpose and potential security implications.
3. **Finding generation**: issues are identified with detailed explanations, severity ratings and remediation guidance.
4. **False positive filtering**: low-impact or false-positive-prone findings are removed to reduce noise.
5. **PR comments**: findings are posted as review comments on the specific lines of code.